Planning a yearly look back at past conversations, the analyst for a comic-book pricing tool assumes that every file in the company's bucket will still be there next spring. That assumption needs checking.

The bucket is customer-owned storage for Enterprise Frontier Safeguards (EFS, in beta) on Claude Platform. The setup file, which comes from the **Connect storage** dialog in the Claude Console, includes lifecycle rules, and those rules expire files after the number of days set for each kind. They cover Transcripts under `transcripts/`, Safety Case files under `review-cases/`, `review-summaries/` and `review-notices/`, and even the responses that the team itself writes under `review-responses/`.

The analyst should look up the number of days set for each and schedule the review within those periods.